**Pointing straight at an installed dependency**

Looking for a shortcut, Priyanka wired her plugin's hook to a file path inside the plugin's `node_modules` folder, where npm had placed a spelling checker. It ran on her machine, but the Claude plugin directory's scan answered with **Installs code in a way the directory can’t check**.

The scan flags any command in a hook, a skill's `` !`…` `` line, or a script that names a file inside the plugin's `node_modules`. Because her organization has Verified status, the scan refuses a new plugin with this problem, and an update that adds it, while leaving alone what a live version already has.

She has two fixes. She can run the package through `npx` at the version recorded in `package-lock.json`:

```bash
npx -y <package>@1.2.3
```

Or she can copy the file she needs into the plugin itself.